**How can I tell a Claude Code marketplace refresh actually worked?**

Look for the confirmation line, which depends on where you ran the command. A marketplace is the catalog Claude Code installs plugins from, and you can refresh your local copy of it in two places.

In a terminal, run:

```shell
claude plugin marketplace update <marketplace>
```

Success prints `Updated marketplace: <name>`.

Inside a running Claude Code session, type:

```text
/plugin marketplace update <marketplace>
```

Success there shows `✔ Updated 1 marketplace`. Once you see either line, retry the plugin install that failed on a stale catalog.